**`mcp.linear.app` and `mcp.notion.com` typically want OAuth, not API keys**

`mcp.linear.app` and `mcp.notion.com` are hosted MCP (Model Context Protocol) servers, and servers of this kind typically require OAuth bearer tokens. Those tokens come from an auth system separate from the service's native REST API keys. Storing a REST key as a Claude Managed Agents vault credential for such a server should therefore not be expected to work. Notion shows the split: an `ntn_` integration token is accepted by Notion's REST API and will not authenticate to the Notion MCP server.